An organization that wants to send requests with the model ID `claude-mythos-5-2` starts with an application. The place to apply depends on the intended work: each applicant goes to the Anthropic verification program covering its own use case. One such route is named the Cyber Verification Program, though it is only one of Anthropic's verification programs. Applying this way is how access to Claude Mythos 5.2, the version of Claude Fable 5.2 for verified organizations, is requested.